**Q: Before I build Claude spend alerts and a finance export from scratch, has anyone published worked examples?**

Anthropic has. The Claude Cookbook at platform.claude.com/cookbook contains detailed implementations of common tasks for the Usage and Cost API, the legacy reporting API for Claude Console organizations. Both of your needs are covered: budget monitoring sets up alerts for spending thresholds, and CSV export generates reports for finance teams. Three more use cases are worth a look:

- **Daily usage reports** track token consumption trends.
- **Cost attribution** allocates expenses by workspace for chargebacks.
- **Cache efficiency** measures and optimizes prompt caching.

For new integrations, the Usage and Cost Analytics API (beta) is the recommended API rather than the legacy one.